A university lab's system administrator, Chen, shares one server among several researchers. Before letting agent containers run there, he wants to cap what each can consume and see which script launches them.

Two scripts do the work in the self-hosted Docker demo of Anthropic's claude-quickstarts repository. `start.sh` builds the image and execs the poller, taking the environment ID from `claude-lock.json` and the environment key from `.env`:

```sh
ant beta:worker poll --on-work on-work.sh
```

`on-work.sh` runs once per claimed work item. It starts an attached per-session container with `--rm` and returns when that container exits. It stays attached because the `ant` CLI stops a work item as soon as its `--on-work` script returns.

Chen's setting is `SANDBOX_DOCKER_RUN_ARGS`, which adds `docker run` flags such as resource limits and networks. He puts his limits there.